Priya has just taken over infrastructure at a small game studio. Going through the studio's Anthropic organization through the Claude API, she finds a record named `github-actions` that points to `https://token.actions.githubusercontent.com`, and she needs to know what it represents before deciding whether to keep it.

The record is a federation issuer, which the Claude API represents as a `FederationIssuer` object. A federation issuer is a registered external OIDC identity provider (IdP). Its presence means that the organization trusts that outside provider for the RFC 7523 jwt-bearer grant.

If Priya concludes that the studio no longer needs the provider, she can call `POST /v1/organizations/federation_issuers/{federation_issuer_id}/archive` with an OAuth access token that has the `org:admin` scope. Admin API keys are not accepted, and the request is rejected with 400 while a live federation rule references the issuer.